Voyage AI by MongoDB is one embeddings provider with a wide variety of models and capabilities, and it is the provider that Anthropic's embeddings guide for Claude Platform walks through. It fills a gap, because Anthropic does not offer its own embedding model (a model that turns text into numerical representations for measuring semantic similarity). Voyage AI is not the only choice: assess a variety of embeddings vendors to find the best fit for your specific use case.